**Case Study: Two Simulations Connected to Model Training**

Two winners of Anthropic's Claude Opus 4.8 Build Day hackathon in June 2026 linked simulation to the training of models. One simulates physical settings and the other simulates people.

**Simulated places.** Custom Universe targets robotics labs, whose robots need large amounts of synthetic data to learn particular tasks in particular settings. A lab can scan a factory-floor machine, place it in a 3D scene and generate data to fine-tune a robotics model for exactly that environment. The usual route requires hiring physicists and engineers for the physics and collision geometry, whereas Custom Universe lets a user drag objects to arrange the scene. The team plans to add precise placement, for instance moving an object by 30 centimeters.

**Simulated people.** Sim Francisco is a model of San Francisco's population made up of synthetic residents. Its builders, Tanmayi Priya Dasari and Tejas Prabhune, are UC Berkeley electrical engineering and computer science majors who met through the campus Machine Learning club. For Prabhune the project also serves as a test for the post-training company he is building. His open question is whether simulated personas can remain consistent enough to train models on long-horizon tasks.

**Reported forecasts.** Sim Francisco's output has been compared with real votes. On models whose knowledge cutoff was October 2023, it put the 2024 presidential vote at 81.3% Democratic, and the actual figure was 83.8%. For San Francisco's Prop A in March 2024, it forecast 70% against a result of 70.38%. It stays within a couple of points of prediction markets like Kalshi and Polymarket.

**A caveat from Anthropic.** The company describes Sim Francisco as an independent hackathon project that uses election forecasting as an example, and says this does not represent its endorsement of AI-simulated election predictions as a use case.